**Fetching an MCP App's HTML the way a host would**

To see exactly what a host downloads when it loads an MCP App, the interactive UI an MCP server supplies for a Claude conversation, request the resource by its `ui://` URI from the command line. The request is an HTTP POST to the MCP endpoint (`http://localhost:3000/mcp` for the quickstart server) carrying two headers, `Content-Type: application/json` and `Accept: application/json, text/event-stream`. Its body is a JSON-RPC message whose method is `resources/read`:

```json
{"jsonrpc":"2.0","id":4,"method":"resources/read","params":{"uri":"ui://quickstart/dice"}}
```